`anthropic_beta_bedrock_memory` is a resource in the Anthropic Terraform provider, which is in public beta. It represents a memory: a text document that sits at a path inside a memory store. Every memory has a unique ID of the form `mem_...`, exposed as the read-only `id` attribute. That ID is the value to pass when retrieving, updating or deleting the memory, and it stays the same when the memory's path changes.